Two beta enums survive the upgrade from v12 to v13 of the Claude API C# SDK (API version `2026-10-21`) under different names, so the fix is to replace the identifier. They type optional properties, which keep their enums even though required one-value properties lose theirs.

| Old name in v12 | Name to write in v13 |
| --- | --- |
| `BetaPackagesType` | `Anthropic.Models.Beta.Environments.Type` |
| `BetaManagedAgentsBashToolConfigParamsType` | `Anthropic.Models.Beta.Agents.Type` |